CLA.md is a file in the GitHub repository anthropics/claude-code-playground. It holds the Individual Contributor License Agreement, version 2.2, for the claude-code-playground project. The agreement calls that project "the Project" and identifies its owner and manager as Anthropic, PBC, which it refers to as "the Company". The repository itself is a playground of Claude Code setups, skills and demos from Anthropic DevRel, and its README states that it is not accepting outside contributions yet.